`kyc-screener` is a component of the KYC Screener plugin on the Claude marketplace. It does four things: it parses an onboarding document packet, runs the firm's KYC/AML (know-your-customer and anti-money-laundering) rules engine, screens against sanctions lists and PEP (politically exposed person) lists, and flags gaps for escalation. The plugin's listing says to use it for new-client onboarding or for periodic refresh.